Claude is asked to keep just one thing permanently in active context when generating media with `quickdesign`: the cardinal rules. Everything else is opened when a request calls for it. A model's gotchas and prompt skeleton are in its card under `models/`, multi-step workflows like the canonical multi-segment talking-avatar method are under `pipelines/`, and principles that apply regardless of model are under `references/`. The rules themselves, along with the decision tree and navigation, live in SKILL.md, the top-level file of the QuickDesign CLI skill.